**Q: Do I have to write a pagination loop when fetching Claude Tag workspaces with the Python SDK? We have quite a few.**

No manual paging is needed. With the Claude Tag API (beta, Claude Enterprise only), iterating over the list result in Python fetches more pages as needed:

```python
client = anthropic.Anthropic()

workspaces = client.beta.organization.claude_tag.slack_workspaces.list()

for workspace in workspaces:
    print(f"{workspace.id}: {workspace.slack.workspace_id}")
```

Each printed line pairs the API's ID for a connected Slack workspace with Slack's own workspace ID. If you inspect the raw JSON response instead, the workspaces sit in a `data` array, and a `next_page` field appears next to it. The client reads an Enterprise Admin API key with `read:claude_tag` from `ANTHROPIC_API_KEY`.